**Print.com connector for Claude: which tools does it expose?**

The Print.com connector for Claude, published by Print.com BV, provides eight tools:

- `get_orders`
- `get_product_accessories`
- `get_product_info`
- `get_product_presets`
- `get_product_price`
- `get_product_share_url`
- `get_shipping_possibilities`
- `list_products`

Seven of the names start with `get_`, and `list_products` is the one exception. The connector's listed features cover the same ground: catalogue browsing, ready-made presets, accessories and finishing, real-time pricing, shipping estimates, shareable product links, and questions about Print.com orders.